**Q: I'm new to Claude and trying to share an artifact from my phone, but I can't find where to change who sees it. What are the steps?**

Switch devices first: sharing settings can't be changed in Claude for iOS or Claude for Android. Use Claude on the web or Claude Desktop, then:

1. Open the artifact and click "Share."
2. On Team and Enterprise plans, add people from your organization and pick an access level for each one. Enterprise plans can add groups too.
3. Below the list of people, open the menu showing who can open the artifact (it may read "Only you") and choose who else can.
4. Copy the link and send it.